The Creative Value Lens, from Claude Academy's AI Fluency for Creative Work course, does not treat its three dimensions as independent. Expression (the experience a work produces), Connection (the relationship it facilitates) and Distinctiveness (what makes it unlike any other work) push and pull on each other. The lesson also teaches that introducing AI into creative work changes these dimensions.